**Briefing for sales leaders: adding Claap to Claude**

*What it is.* Claap is offered as a plugin in the Claude marketplace, with the aim of putting sales context inside Claude. According to Claap's listing, a user can put a question about any deal, call or objection and have a sourced answer within seconds.

*What it draws on.* Recorded calls are one input and synced email is another. Because Claude can answer across email too, what it knows about a deal extends beyond the spoken conversation.

*What it can alter.* The plugin is not read-only. Through it, Claude can create views and AI fields, which are the structured fields Claap uses to label customer signals. It can also update contacts and change a deal's stage, its amount or its owner. Claap states that these edits are written straight through to the HubSpot account the user has connected.

*Who sees what.* The plugin runs on the Claap workspace a team already uses. Claap's listing says every call is scoped to a single workspace and to the permissions of the person using it. Claude's view of Claap matches that person's view exactly, and private spaces remain private.